A wedding-planning agent is deep into seating charts when the venue changes. As a stopgap, the developer glues a bracketed note onto the front of every later message from the couple so that the agent keeps the new venue in mind.

Claude Managed Agents (beta) has an event for this. A `system.message` event appends system-level context to a running session, and that context holds for this turn and later ones. It uses the same SendEvents envelope as a user message:

```json
{
  "events": [
    {
      "type": "system.message",
      "content": [{ "type": "text", "text": "The venue is now the lakeside hall." }]
    }
  ]
}
```

Support depends on the model and is checked against the agent's primary model only. Claude Opus 4.8 and later and Claude Sonnet 5.5 and later are among the supported models; Claude Sonnet 5 is not. The event also cannot go in `initial_events` at session creation.